The sampled flag in a request's W3C `traceparent` header controls whether the Claude API emits OpenTelemetry spans for that request. When the flag is off, the API emits neither the request's span nor the spans under it. The header also carries the trace context that the API reads to nest its spans beneath your application's spans. By default, without that connection, API spans appear in traces of their own.